**Each piece of Claude's streamed reply should get its own panel in my UI. What tells me when to open a panel, fill it and close it?**

The Claude Messages API streams a response as content blocks, such as text or a `tool_use` call, and every block has a three-step life cycle. `content_block_start` fires when the block begins, so open the panel there. `content_block_delta` fires for each token or chunk of incremental content, so append it. `content_block_stop` fires when that block is finished, so close the panel. Here is one text block in raw Server-Sent Events form:

```
event: content_block_start
data: {"type":"content_block_start","index":0,"content_block":{"type":"text","text":""}}

event: content_block_delta
data: {"type":"content_block_delta","index":0,"delta":{"type":"text_delta","text":"Hello"}}

event: content_block_stop
data: {"type":"content_block_stop","index":0}
```

The end of the whole message is a separate event, `message_stop`.